**We have a service account nobody uses anymore. Which TypeScript SDK call sends the DELETE request for it?**

None does, because `client.organization.serviceAccounts` in the Anthropic TypeScript SDK has no delete method. It has `archive`, which is a POST to a path ending in `/archive`. These are the three operations on a single service account:

```ts
// GET /v1/organizations/service_accounts/{service_account_id}
client.organization.serviceAccounts.retrieve(serviceAccountID);

// POST /v1/organizations/service_accounts/{service_account_id}
client.organization.serviceAccounts.update(serviceAccountID, { ...params });

// POST /v1/organizations/service_accounts/{service_account_id}/archive
client.organization.serviceAccounts.archive(serviceAccountID);
```

Each one returns a `ServiceAccount`. Reading with `retrieve` and archiving with `archive` need only the service account ID, while changing the account with `update` also takes a params object.